**Q: When an agent asks the user to pick between options, I thought those choices could only be text labels. That's pretty weak for choosing a visual design. Am I stuck with it?**

You aren't limited to text. The AskUserQuestion Previews demo in Anthropic's `anthropics/claude-agent-sdk-demos` repository is a branding assistant, built on the Claude Agent SDK, that renders AskUserQuestion options as visual HTML preview cards instead of plain text labels.

It gets this by opting in to the HTML preview format:

```
previewFormat: "html"
```

With that setting, each option includes a styled HTML mockup, so the user can look at a choice instead of reading a name for it. The demo is for local development only and shouldn't be deployed to production or used at scale.